**Flagged content on Azure, operational data outside it**

Usage and billing data, identifiers, and safety classifier scores hold no prompts or completions, and Anthropic keeps this operational data on its own systems, outside Azure. The conversation text follows a different path. Prompts and completions are processed by Anthropic on Azure infrastructure, which is also where any retained content is stored, including content flagged by safety systems for Anthropic's review. This split describes Microsoft Foundry Claude deployments configured as Hosted on Azure, one of the options for an organization running Claude Desktop on third-party (3P), the mode that uses a configured inference provider.